**Q: I copied a snippet for Claude's Message Batches API, and Python says `Request` and `MessageCreateParamsNonStreaming` are undefined. Where do they come from?**

Both types ship in the `anthropic` Python SDK, in two separate modules:

```python
from anthropic.types.message_create_params import MessageCreateParamsNonStreaming
from anthropic.types.messages.batch_create_params import Request
```

Watch the paths. `MessageCreateParamsNonStreaming` comes from `message_create_params` directly under `anthropic.types`, while `Request` comes from `batch_create_params`, one level deeper under `anthropic.types.messages`.

`Request` represents one entry in a batch and takes `custom_id` and `params`. `MessageCreateParamsNonStreaming` is what you pass as `params`, with fields like `model`, `max_tokens` and `messages`. The list of `Request` objects then goes to `client.messages.batches.create(requests=[...])`.